**Instructions that should always apply in Claude**

Some directions are meant to hold no matter what you ask Claude to do. Placing them in a custom skill does not work, since Claude loads a skill only for tasks that fit the description in its `SKILL.md` file, and other conversations go ahead without it. For guidance that must be present in each conversation, write it into your personal preferences or your project instructions, which are among Claude's personalization features.